# Design note: deploying `sshHostAllowlist` for Claude Desktop

**Goal.** Desktop SSH sessions in the Claude desktop app should reach the development boxes and one bastion host. The managed-only key `sshHostAllowlist` expresses this as an array of hostname patterns:

```json
{
  "sshHostAllowlist": ["*.devboxes.example.com", "bastion.example.com"]
}
```

**Pattern choice.** The first entry admits `devboxes.example.com` itself together with its subdomains. The second has no wildcard, so it is compared exactly with the hostname after `~/.ssh/config` resolution. Letter case doesn't matter in either entry. We avoid `*` because it matches any host.

**Placement.** Where an organization delivers server-managed settings, the same list should be set both there and on each computer. Where it doesn't, Desktop by default reads the key from one managed source. A policy helper can't supply the list, since Desktop doesn't read this key from a helper; the key goes in the policy or file that names the helper.

**Several admin sources.** Setting `managedSourcesBehavior` to `"merge"` in the highest-ranked source makes Desktop combine the allowlists of every admin source. A host can then be allowed by matching just one of them. An empty array normally turns SSH sessions off, but under `"merge"` an empty array in a single source can leave sessions on for whatever hosts another source lists.

**Malformed values.** Claude Desktop v2.26454.0 or later treats an unreadable value, such as `true` or an object, as an empty array until someone corrects it, which turns SSH sessions off. A `null` behaves differently: it counts as unset, and an unset key allows any host, except that SSH sessions are off by default with a third-party provider.